**Every sprint adds tools, and wrong-tool calls are creeping up. What should we change?**

*We run `claude-sonnet-5-5` on the Messages API. Our logs show more wrong picks now than when the list was short. Do we have to freeze the tool list?*

There's no need to freeze it. You have described two of the conditions under which the tool search tool is the right choice: a tool library that grows over time, and tool selection accuracy that drops as tools are added. Either one is enough. Tool search loads a focused set of relevant tools on demand in place of the whole catalog. Add the search tool to your `tools` array and set `defer_loading: true` on the definitions to load on demand, leaving the search tool itself non-deferred:

```json
{
  "type": "tool_search_tool_regex_20251119",
  "name": "tool_search_tool_regex"
}
```